The `input_transformations` array and thinking blocks with empty text are two parts of a Claude API response that a library, proxy or gateway should return to its caller when working with models that have preserved thinking. An empty-text thinking block is not broken or partial. It is complete, because its `signature` holds the reasoning in encrypted form, so an intermediary should not filter it out of the response.